`authentication_error` is the `error.type` that the Claude Compliance API pairs with HTTP status 401 Unauthorized. For key-based requests, it signals that the credential sent was a Compliance Access Key (prefix `sk-ant-api01-...`) or an Admin API key (prefix `sk-ant-admin01-...`) and that the key failed to authenticate because it was invalid, deactivated or expired. Scopes play no part in this error. Once a key authenticates, a lack of the right scope produces 403 Forbidden with the type `permission_error`.

```json
{
  "error": {
    "type": "authentication_error",
    "message": "API key is invalid."
  }
}
```